**Q: Getting 409 `scan_pending` when switching plugin versions. What now?**

Wait for the content scan to finish, then send the same request again. When an organization has content scanning enabled, the Update Plugin endpoint of the Claude Enterprise Plugins API (`POST /v1/organizations/plugins/{plugin_id}`) refuses to serve a version whose `content_scan.status` is `processing`. It answers with HTTP 409 and the `error_code` `scan_pending`, which means the scan of that version is still running.

Check the code in `error.details.error_code` before retrying, since this endpoint also returns a 409 for `skill_name_taken`, which is a skill naming conflict and has a different cause.